**I figured only the first-party Claude API checks user profile IDs and the cloud versions let anything through. True?**

No. A user profile ID is the `uprof_` value that you send to attribute a request to one end customer, and four platforms check it on every request:

- the Claude API
- Claude Platform on AWS
- Claude Models on Google Cloud (Anthropic managed)
- Microsoft Foundry deployments hosted on Anthropic

When the check fails on any of these, for example because the ID is malformed, the response is a `400` error of type `invalid_request_error`. A value such as `not-a-profile` triggers it. Claude Models on Google Cloud (Google managed) and Amazon Bedrock aren't on this list, so look up how each of them checks the ID before assuming the same result.